While building a travel booking agent in C#, a developer wants to measure the size of a request before sending it to Claude, tool definitions included. He reuses the collection of tools from his message call in the measuring call and gets a type error at build time.

The error comes from a difference between two request classes in the Claude API C# SDK. Token counting with `client.Messages.CountTokens` takes `MessageCountTokensParams`, and its `Tools` property uses the union type `MessageCountTokensTool`. Creating a message with `client.Messages.Create` takes `MessageCreateParams`, whose `Tools` property uses `ToolUnion`. Both properties share a name, but their union types are different.

To count tokens with tools, he supplies them as `MessageCountTokensTool` values for the counting call and keeps `ToolUnion` for the message call. The compiler flags the mismatch when it matters, so the problem appears during the build.